On a Team or Enterprise plan, an Owner or Primary Owner has to act before members can let Claude sign in with 1Password logins, because that person turns the feature on first. A user also needs the required apps and extensions installed and set up, and makes the connection to 1Password in Settings > Connectors. These are the setup requirements for the beta 1Password integration for Claude.